**CMEK setup for EFS on Google Cloud, in order**

CMEK (customer-managed encryption key) setup for Enterprise Frontier Safeguards (EFS, beta) on Google Cloud has four stages, done in this sequence:

1. Create a Cloud KMS key ring and a key inside it.
2. Grant the EFS key service access to the key, for each region it serves.
3. Register the key with Anthropic and save the returned ID, which starts with `ekey_`.
4. Pass that ID, region by region, to the data controls API along with the buckets.

The whole sequence is optional and is skipped by platforms that don't want their own key.